Bringing your own `http.Client` is one way to customize how a Go application reaches the Claude API, and adding request middleware is another. The Anthropic Go SDK gives each its own option: the replacement client goes through `option.WithHTTPClient`, and middleware goes through `option.WithMiddleware`. If the goal is troubleshooting, a third option might be helpful, namely `option.WithDebugLog(nil)`, attached here to one request.

```go
// params is an anthropic.MessageNewParams
message, err := client.Messages.New(context.TODO(), params, option.WithDebugLog(nil))
```